An IT administrator, Tomasz, turned on automatic deletion of idle sessions across his company and exempted a handful of users with one configuration key. He has not looked at that setting since, and now one of the exempted users says that old conversations are gone.

The key was `sessionRetentionHold` in Claude Desktop on third-party (3P). Claude Desktop stopped reading it on December 17, 2026. The app deletes the idle sessions of the users that the key covered, under the retention periods that are set for them. Deleted sessions can't be recovered, so anything already removed for Tomasz's user is lost.

Leaving the key in the configuration protects nothing. Tomasz should check his configuration for `sessionRetentionHold` and replace it now. The same applies to any deployment that relied on the key to keep some users' sessions, for example under a legal hold.